A team building a translation service hands each incoming document to a helper agent inside one long-lived session. By afternoon, dozens of finished helpers are sitting around doing nothing, and the team wonders how to clear room for new ones.

In Claude Managed Agents (beta, header `managed-agents-2026-04-01`), every agent in a multiagent session works in its own session thread. A session holds at most 25 child threads at once, and idle ones keep counting. Archiving a thread whose work is complete gives its place back. The step is optional, so a session that stays well under 25 can skip it.

With the Python SDK:

```python
archived = client.beta.sessions.threads.archive(thread.id, session_id=session.id)
print(archived.status, archived.archived_at)
```

The thread ID goes first and the session ID is a keyword argument. The returned object carries `status` and `archived_at`.